`stop_details` on a Claude streaming refusal, where a safety classifier stopped the response, does not always say why. Its `category` and `explanation` fields can both be `null`. An app that displays `explanation` to users would then have nothing to show, so it should keep a message of its own ready, for example "This response was stopped. Try rephrasing your message."